**Linked billing: the billed organization's credit is what counts**

Linked billing works in two directions, and the credit rules follow whoever receives the charge. When your app bills a customer, what can pay is determined by the customer's Claude organization. When an app from another company bills you, it's determined by your own organization. Not all credit is able to pay for these Claude API requests, so knowing which account to examine matters. The feature is in beta under Claude Platform OAuth.